**A 404 when continuing a Thread in the Claude Messages API**

Continuing a Thread in the Claude Messages API depends on usable Thread state existing for the response given in `previous_message_id`. When the API finds no such state, it responds with status 404, whereas Thread errors such as `thread_already_continued` use 400. Recovery means beginning a new Thread: the caller resends the entire conversation and includes `thread: {"type": "create"}`. The error code attached to this 404 response is `thread_not_found`.